To work with the plugins, repositories, credentials, domains or targets of one Claude Tag bundle, a request goes to a path under `/v1/organizations/claude_tag/bundles/{bundle_id}/`, where `{bundle_id}` picks the bundle. The Anthropic Python SDK maps those five path segments to five beta attributes with identical names, reached through `client.beta.organization.claude_tag.bundles`. Credentials, for example, come from `bundles.credentials`, and targets from `bundles.targets`. The sketch below reads from two of them, assuming an SDK `client` and a known `bundle_id`.

```python
plugins = client.beta.organization.claude_tag.bundles.plugins.retrieve(bundle_id)
targets = client.beta.organization.claude_tag.bundles.targets.list(bundle_id)
```